**All of this session's repos are on github.com, so our GitHub Enterprise server can't be part of the relayed traffic, can it?**

It can be. In a Claude Code session that uses Anthropic-managed git (the git access claude.ai sets up for a session), the self-hosted Agent Proxy decrypts requests to github.com, which serves git, and to GitHub's API, upload, and archive hosts. Those requests can include ones to a GitHub Enterprise host that your organization has registered with Claude, even when every repository in the session is on github.com.

The proxy sends each such request to Anthropic whole, and Anthropic then makes the request as the session's GitHub identity.